# Four wrong assumptions about Claude Enterprise MCP tunnels

An MCP tunnel's proxy forwards connector requests to MCP servers through named routes. The corrections below cover research preview tunnels in claude.ai only from release 3.0.0 onward.

**"Listing one server in the egress policy leaves the others alone."** On Helm with the chart's egress policy on, the top-level value `networkPolicy.egress.mcpServers` needs your MCP server, and a missing entry is one thing to check when the proxy logs `upstream connection failed` or `DNS lookup failed`. The first entry also ends the default rule that allows all pods in the release's namespace. If the list is empty, enter your other servers along with the new one.

**"My server will learn its public address from `X-Forwarded-*`."** The proxy removes those request headers, along with `Cookie`, `Forwarded`, `X-Real-IP`, and similar ones, and it supplies no forwarding headers of its own. A server that builds its public URL from `Host` or forwarding headers needs the tunnel hostname set in its configuration.

**"`team_wiki` is as good a route name as `team-wiki`."** Wildcard certificates don't cover an underscore, so the first name leads to `tls handshake failed` on each request. Rename the route with hyphens and apply the change. Because the connector URL changes with the name, add the connector using the new URL.

**"An unexpired certificate of my own must be acceptable."** Expiry is only one cause of repeated `tls handshake failed` lines. Anthropic also rejects a certificate that you supplied if it misses a requirement. Check the server certificate, and renew it with one that passes.